**Are blank rows in a project report a bug?**

Blank project or tag values on some rows are normal in the Usage and Cost Analytics API's beta reports by project and project tag (header `analytics-usage-cost-2026-08-24`). If you want a list of just the rows lacking a tag value, filter for usage with no value. If you want to know which of them belong to a project and which have no project ID at all, send a request that groups by project and project tag together.